`content[0].text` is an unsafe way to read a Messages API response from Claude Sonnet 5.6. It takes the first content block as the answer, yet any response from this model can open with one or more `thinking` blocks, and the expression breaks when that happens. Loop over the blocks and select by `type` instead, as in this Python SDK example:

```python
for block in response.content:
    if block.type == "text":
        print(block.text)
```